No bookkeeping code is required to carry Claude's tool calls and their results into the next request, provided you let the SDK manage the conversation. After a turn in which Claude asks for tools, both Claude's message and the results get added to a stored history, and another request follows. The cycle stops at the first reply that asks for no tool. This default belongs to the tool runner, the beta agentic-loop helper in the Claude SDKs, and it applies whenever your loop body leaves message history unmodified.